Imagine an application with a switch that turns off all browser tools by setting `enabled` to `false` on each member tool. The Claude API rejects that request, and the working approach is to omit the entry from `tools` entirely. Rejection also follows an unrecognized member name, or a member field that is neither `defer_loading` nor `enabled`. All three checks apply to the `configs` object of a client toolset, whether `browser_toolset_20260801` (browser use) or `computer_toolset_20260801` (computer use).